**Connector support for CPT coding**

For CPT procedure codes, the Claude for Healthcare `procedure-coding` skill in Anthropic's anthropics/healthcare repository can draw on a connector, but only when one has been configured; having it is not a requirement. The two tools involved are `cpt_search_codes` and `cpt_lookup_code`. Both belong to the connector named `cpt_codes`, which the skill's README presents as optional for CPT work.